A junior developer at a logistics firm knows she has to add a dispatcher to the company's Zoom account from code, but not what to put in the request.

The example code in the "User and Meeting Creation Chain" guide of the Zoom plugin for Claude (`anthropics/knowledge-work-plugins`) sends a POST to `https://api.zoom.us/v2/users`. The JSON body has an `action` field and a `user_info` object with `email`, `type`, `first_name`, `last_name` and `password`. For `type`, 1 means Basic and 2 means Licensed. Two headers go with it: `Authorization`, carrying the access token as a bearer token, and `Content-Type`.

```javascript
const response = await axios.post(
  'https://api.zoom.us/v2/users',
  {
    action: 'create',  // Sends activation email
    user_info: {
      email: userInfo.email,
      type: userInfo.type || 1,  // 1=Basic, 2=Licensed
      first_name: userInfo.firstName,
      last_name: userInfo.lastName,
      password: userInfo.password  // Optional
    }
  },
  {
    headers: {
      'Authorization': `Bearer ${accessToken}`,
      'Content-Type': 'application/json'
    }
  }
);
```